A Claude Code user who wants to see where tokens went, how the cache performed, what subagents and skills consumed, and which prompts were expensive can get that picture from the transcripts under `~/.claude/projects`. The result is a self-contained HTML page that can be explored, written into whichever directory is the current working directory. Anthropic provides this as the session-report skill, defined in `plugins/session-report/skills/session-report/SKILL.md` within the `anthropics/claude-plugins-official` repository on GitHub.